**`inferenceCredentialHelperArgs` in profiles and the registry**

`inferenceCredentialHelperArgs` is an array-typed key in Claude Desktop on 3P that carries the arguments for the credential helper, the executable that prints the inference token. When you set it through a macOS configuration profile or the Windows registry, the array has to be written as a JSON string, the same as the other array-typed keys. For example, the string value holds this text:

```
["--environment", "production"]
```